An IT administrator, Rashid, gets a ticket: on one older workstation, a developer's specialized Claude Code helper behaves like the standard one whenever she picks up a conversation from a different folder, and nothing on screen explains it.

The installed version is the first thing to check. Before Claude Code v2.1.216, resuming a session whose custom agent (set with `--agent` or the `agent` setting) couldn't be found carried on silently as the default agent. The lookup also covered only the directory the user resumed from, so a project-scoped agent was lost on any resume from elsewhere.

From v2.1.216, Claude Code searches the session's original directory first, provided that workspace is trusted, and then the current one. If the agent is still missing, it warns that the agent "is no longer available" and that its tool restrictions no longer apply.